Sofia manages her consulting firm's Claude organization on the Enterprise plan and has set network-level limits on it. A consultant mentions that he messaged Claude in Slack from a hotel last night and got a reply. Sofia wonders whether her settings are broken.

The reply doesn't point to a fault. Two network controls for a Claude organization are available on the Enterprise plan: the organization's IP allowlist and tenant restrictions. Neither one covers the messages people send Claude in Slack through Claude Tag. Sofia shouldn't count on them to limit those messages, and she should note the gap when she describes the firm's setup.

The organization's IP allowlist is also distinct from an IP allowlist on one of the firm's own services, which decides which networks may reach that service.